**Briefing: the Zoho Analytics plugin in the Claude marketplace**

Zoho Analytics is one of the plugins listed in the Claude marketplace, at claude.com/marketplace/plugins/zoho-analytics, where the page offers an "Add to Claude" link. The listing sums up its purpose in one line: "Turn natural language into data insights." It then names three things a user can do using Zoho Analytics: analyze BI data (BI stands for business intelligence), visualize trends, and answer complex business questions.

The component that the listing describes in technical terms is the Zoho Analytics MCP Server, which carries a Beta label. MCP is short for Model Context Protocol, and the server implements it. In the listing's words, MCP is "a standardized interface that enables AI models to interact seamlessly with applications." In this case the application on the other side of that interface is Zoho Analytics.

The listing classes the server as middleware, meaning software that sits between two other systems and connects them. Here the two sides are AI agents and Zoho Analytics, and the server bridges the connection between them. According to the listing, the result is data analysis capability delivered through a unified interface. Anyone evaluating the plugin should keep in mind that the MCP Server is in Beta and that these capability descriptions are the listing's own claims.